**Q: Westlaw Deep Research in Claude can pull every case discussing a fact pattern, can't it? I assumed that's what "deep" meant.**

That is one of the uses the `cocounsel-legal:deep-research` skill rules out. For an exhaustive review of fact patterns, such as a request beginning "Find all cases discussing...", Claude is told to suggest Precision Research on Westlaw. A request for an exhaustive list of results gets a similar redirect, to Boolean search or Precision Research on Westlaw. The skill also declines the job of identifying potential causes of action, and for that it names Claims Explorer on Westlaw as the alternative.